The **Connect a gateway** dialog in Claude Tag admin settings displays two values that help in configuring a custom gateway such as the sample in anthropics/claude-tag-wif-gateway-sample. One is the organization's **Subject prefix**, `wimse://identity.anthropic.com/org/<YOUR_ORG_ID>/agent/`, the shared start of its agents' token subjects. The other is the **Control subject**, which the console's connection check uses. Individual agent IDs, the `cagt_` values, are not listed in the console.